Agent updates in Claude Managed Agents (beta) handle an omitted `multiagent` setting by one of two rules, and the agent's current type decides which one applies. When the update switches the agent from `coordinator` to `multiagent_20261001`, it replaces the whole `multiagent` block, and every setting left out takes its default. When the agent already has the `multiagent_20261001` type, a setting left out keeps its stored value. The switching update therefore needs the full block, while later updates can carry only the settings that change. Amazon Bedrock accepts only the `coordinator` type.